Before signing off on a five-line quote, a senior estimator wants to know what she will have in front of her. At Gate 3, the review stop in the rfq-to-quote skill of the Claude for Manufacturing plugin, Claude shows a set of items for each line. It names the path that ran and gives the model's document reference, or says the features were hand-entered, or that no model was built and why. It shows the drawing revision every feature was read from and the tolerances as read, each with its reading basis and source. Datums appear as stated and inferred, with inferred ones named. She also sees the stock and its fit check with any flag, the operation list setup by setup with its assumptions, the integrity result, and `questions_for_estimator`.